The person who runs the fleet office's Claude workspace is on leave for two weeks, and a setting needs changing today. Gareth oversees the whole agency's deployment and wonders whether he has to wait for her return.

As a tenant administrator in Claude for Government, he can step in directly. The fleet office's workspace is an organization, which holds its own users, seats, spend caps and product settings. On the Organizations page, Gareth clicks the organization's name, which opens its organization admin view. In that view he is acting as an Owner of the organization, so he can manage its users, seats and settings. The same click works for each organization in the list, including one that was just added.